Zendesk's router for its custom agents was still being built when Anthropic's Zendesk case study described it. Its job is to send each task to the right place. Simple requests, like working out what a customer is asking for, take one call to Sonnet (Zendesk chose Claude Sonnet 4.6 for these agents). Harder requests go through a longer process where the agent plans its steps before acting. After each run, the agent reviews its own work and saves what it learned as a skill it can use next time.